Whether the Sentry MCP OAuth credential of the Sentry triage Managed Agents quickstart is still healthy can be tested whenever needed from the `ant` CLI. The check answers with one of three statuses, `valid`, `invalid` or `unknown`, and identifies the refresh step or MCP step that is failing. Given the vault's ID and the credential's ID, the command is `ant beta:vaults:credentials mcp-oauth-validate --vault-id <vault-id> --credential-id <credential-id>`.